A developer at a small logistics firm had grown comfortable writing instructions that got good single answers from a language model. Her next project was different: software that would work out its own steps, carry them out, and change course when something went wrong. She wondered whether the habits she had built for one-off prompts would carry over, and she went looking for a talk on the question.

One session at Code w/ Claude 2026 addresses it directly. Titled "The prompting playbook," it covers how to apply core prompting principles to agentic systems, which it characterizes as systems that plan, act, and adapt. That matches her problem, since her new software has to do all three. The session's page is on claude.com at https://claude.com/code-with-claude/session/tyo-the-prompting-playbook.